Rafael works on a retail analytics team that uses Claude through Google Cloud. He has the `gcloud` command-line tool set up and wants to list the sales reports the team uploaded, but he can't tell which address to call or where the workspace goes.

On Google Cloud (Anthropic managed), the List Files path `/v1/files` sits at the end of a longer URL on `claude.googleapis.com`. That URL contains the project, the `global` location, the workspace ID and an `invoke` segment:

```bash
curl https://claude.googleapis.com/v1/projects/$ANTHROPIC_GOOGLE_CLOUD_PROJECT/locations/global/workspaces/$ANTHROPIC_GOOGLE_CLOUD_WORKSPACE_ID/invoke/v1/files \
    -H 'anthropic-version: 2026-10-21' \
    -H "Authorization: Bearer $(gcloud auth application-default print-access-token)"
```

Rafael sets `ANTHROPIC_GOOGLE_CLOUD_PROJECT` and `ANTHROPIC_GOOGLE_CLOUD_WORKSPACE_ID`, and both values land in the path. The bearer token is the output of `gcloud auth application-default print-access-token`, which the shell runs inside the command.